An appliance-repair helper links to manufacturers' PDF manuals, which technicians consult throughout a job. Manufacturers sometimes update those files, so the developer writes a step that downloads each manual after turn one and embeds it in place of the link.

On the Claude API, preserved thinking verifies each replayed `thinking` block against the conversation that preceded it. Switching an earlier block away from a `url` source is itself an edit to that conversation, so the embedding step breaks the reasoning it was meant to protect.

The choice has to be made before anything is sent. An image or document that will be referenced across turns goes in as a `file_id` or as base64 from the very first request and is replayed in that form. The helper should fetch the manual first and then open the conversation with it.